**Policy commands in `ai-governance-legal`**

The `ai-governance-legal` plugin in Anthropic's Claude for Legal offers three commands for AI policy work. `/ai-governance-legal:reg-gap-analysis` diffs a new AI regulation against the team's governance posture. `/ai-governance-legal:policy-monitor` keeps the AI policy current with practice. `/ai-governance-legal:policy-starter` drafts a firm AI usage policy from published model policies, adapted to the practice profile. The plugin also has `/ai-governance-legal:cold-start-interview`, which learns the team's AI governance practice, and `/ai-governance-legal:matter-workspace`, which manages practice-level matter workspaces.